About 32–34 seconds on the backend was the observed time to transcribe a ~59.2 MB MP4, yet some browser requests of that size ended in a frontend `504` while the backend logs afterward recorded `200`. Smaller files took about 26–37 seconds (~38.6 MB MP4) and about 26 seconds (~17.2 MB MP4). These figures are deployed-sample observations for the synchronous fast mode of Zoom AI Services Scribe, reported by the Zoom plugin's `scribe` skill for Claude.